`ant auth login --profile admin --scope "org:admin"` is how a person obtains an interactive OAuth token for Anthropic's Admin API, the organization-management API under `https://api.anthropic.com/v1/organizations/*`. The `ant` CLI performs the login, `--scope` requests the `org:admin` scope, and `--profile admin` places the login in a profile of its own. Because that profile is dedicated to admin work, routine commands don't run with elevated access.

```bash
ant auth login --profile admin --scope "org:admin" --base-url https://api.anthropic.com
```